To learn which file Claude wants to touch, a language flashcard app scans Claude's sentences for anything ending in `.txt`. The guesswork fails whenever a reply mentions two decks.

With the text editor tool on the Claude API, no scanning is needed. Claude's request arrives as a `tool_use` block, and the arguments sit in that block's `input`: `command` names the operation and `path` names the file. A Python handler reads them with `.get`, using an empty string as the default, then branches with `match command:`.

```python
def handle_editor_tool(tool_call):
    input_params = tool_call.input
    command = input_params.get("command", "")
    file_path = input_params.get("path", "")

    match command:
        case "view":
            # Read and return file contents
            pass
        case "str_replace":
            # Replace text in file
            pass
        case "create":
            # Create new file
            pass
        case "insert":
            # Insert text at location
            pass
```

Validate `file_path` before using it, to prevent directory traversal.